Workspaces depend on geo checks for compliance and data residency, so Claude Managed Agents (beta) tests an agent's inference geo pin repeatedly. Take an agent whose `model` object sets `inference_geo` to `"global"`. The API validates that value as it is set, again at each session creation, and once more on every session turn. If `"global"` later stops being permitted, session creation from that agent is blocked and running sessions accept no more turns, even though the pin was valid originally. The workspace setting behind each check is the `allowed_inference_geos` list.